A bug report at a used-textbook marketplace traces back to a hand-written function. After each browser action, it packs the outcome into a `tool_result`, the block that tells Claude what a tool call produced, and it sometimes gets the packing wrong.

Moving to the browser toolset in Anthropic's Python or TypeScript SDK removes that function. With this beta class, the developer supplies a driver, the component that operates the browser. The SDK sends each call that passes the configured checks to the driver, takes whatever the driver returns, and builds the `tool_result` from it. The computer toolset, also in beta in both SDKs, does the same for a desktop.

The split is useful when debugging. The content of a `tool_result` originates in the driver's return value for that call, while its construction belongs to the SDK.